**Decision Guide: Which Poptin Skill Fits the Task**

The Poptin plugin for Claude, titled "Email Marketing & Pop Ups - Poptin" in the Claude marketplace, bundles a Poptin connector that connects to mcp.popt.in with four skills. The skill descriptions in the listing say what each is for, and two of them also say what the skill is not for.

**If the task is to review results or see what is saved,** the match is analyze-poptin-performance. Working from the connected Poptin account, it reviews popup and email campaign performance, inspects saved segments (defined groups of subscribers), and lists contact-property definitions.

**If the task is to change how the audience is organized,** choose manage-poptin-audiences. Segments, contact properties and subscription topics can be created, previewed, updated and managed with it through Poptin MCP. Bulk contact import and campaign sending are outside its intended use.

**If the task concerns an email campaign,** manage-poptin-email-campaigns applies. It handles creating, editing and designing campaigns, launch-readiness review, approved test sends, sending or scheduling with confirmation, and management of campaigns that already exist. Popup design is not its job.

**If the task involves a popup or embedded form already in Poptin,** turn to manage-poptin-popups. It can inspect, rename, pause, resume or delete one, or change its domain. The same skill explains the current limits on popup creation and design.

Segments and contact properties come up in two skills. The analysis skill inspects segments and lists property definitions, while the audience skill is the one described as creating and updating them.